**Q: My understanding is that if Anthropic's ap-processor skill has no cash data, it's supposed to admit that instead of acting as though I can afford the payments. Correct?**

Correct. The ap-processor skill, part of Anthropic's Small Business plugin, handles two cases when it proposes a payment run, which is the batch of vendor bills it suggests paying.

When `cash-flow-snapshot` data is available, Claude is told to show the balance after the run and whether payroll still clears. The skill's made-up example reports a balance after the run of USD 31,400 and notes that payroll of USD 18,900 clears on the 15th.

When that data is not available, Claude is told to say so plainly rather than imply that the run is affordable.